Novelists load whole manuscripts into a writing assistant built on Claude Sonnet 5.5. One moment they want a synonym, and the next they want plot holes traced across twelve chapters. The developer changes the request-wide thoroughness setting for each question and sees the manuscript drop out of the prompt cache, which stores already-processed prompt prefixes.

That setting is `effort`, and changing the top-level `output_config.effort` between requests can invalidate all or part of the cache. Claude Sonnet 5.5 offers another route on supported platforms: a per-message `output_config`, which sets a new level through a `system` message in `messages` and preserves the prompt cache.

Pair it with adaptive thinking, the model's default mode. Under `thinking: {"type": "between_tools"}`, which skips up-front thinking, a per-message `output_config.effort` at a different level returns a 400 error. Check platform support before relying on per-message changes.